A manufacturer's Investigator's Brochure, Instructions for Use (IFU) or technical specifications may be flagged TBD when necessary in a drafted protocol's reference list. Publications on the disease, the intervention's mechanism and prior studies follow AMA or Vancouver citation format. Comparable trials that informed the design are cited with their NCT number from ClinicalTrials.gov. These three rules belong to Section 11 (References) as described in `04-protocol-operations.md`, the Step 4 file of the clinical trial protocol skill that Anthropic publishes in its life-sciences repository on GitHub.